**One command for listing memory and reading it**

An agent that consults its memory needs to learn which files exist and then read them. In the May 22, 2025 Claude Cookbook memory tutorial for Claude Sonnet 4.6, one command covered both needs, and the path decided the result. Given the directory path `/memories`, it answered with "Directory: /memories" followed by the entry "- review.md". Given the file path `/memories/review.md`, it answered with numbered lines, starting with `1: # Code Review: Multi-threaded Web Scraper`. That command is `view`, part of Claude's memory tool, the client-side file store for notes kept across conversations.